**One lever for chattier or quieter agents**

Some products want an agent that reports often, and others want one that mostly works in silence. Both get there by spelling out in the prompt what updates should look like. Sample updates in the preferred style usually accomplish more than a list of things to avoid. Such guidance benefits Claude Opus 5, which narrates readily during agentic work, previews its next steps, and often produces more text per message than earlier models.